A `409` labelled `memory_precondition_failed_error` is the response to a `client.beta.memory_stores.memories.update` call (Python SDK) whose `content_sha256` precondition does not match the memory's current state. The precondition is a hash, taken from an earlier read, that guards the write against concurrent changes. This error belongs to Claude Managed Agents memory stores (public beta), where each memory is a text file. To recover, read the memory again with `memories.retrieve` and retry the update against that fresh state, using the newly read `content_sha256`.